**My parser for attestation events breaks because `status` or `previous_status` is sometimes missing. When is that expected?**

Both fields are optional and nullable on the `org_security_control_attestation_updated` activity in the Compliance API feed (`GET /v1/compliance/activities`), and each has a defined case where it's absent. `status` holds the attested status for the security control, and it's left out when the attestation was cleared. `previous_status` holds the status from before the change, and it's left out when `action` is "attested", the action for a control that had no attestation until then. Have the parser accept a cleared attestation with no `status` and a newly attested one with no `previous_status`.